The aquarium's animal-care server started with a feeding-schedule lookup and gradually gained tools for ordering supplies and editing staff shifts. Now that keepers reach it from Claude, its developer wonders whether Anthropic polices what passes through.

Under a Claude Enterprise MCP tunnel, which carries requests from Anthropic to MCP servers (tool servers) inside a private network, the organization is responsible for all content and traffic that transits the tunnel. Two duties apply directly here. The aquarium must require OAuth sign-in on each MCP server, since the tunnel doesn't authenticate to those servers and Claude can call a route on behalf of any member. It must also limit each server to the tools that its purpose requires. For an animal-care server, the developer adds OAuth and removes the purchasing and shift-editing tools.